**Marking a critical issue in an MCP SDK**

A failure of core functionality or a high-severity security problem is the most serious kind of issue that a Model Context Protocol (MCP) SDK repository labels. When such an issue is actionable, it takes the top of the four priority levels. The SDK tier system also computes a metric from this label, critical bug resolution time, measured from the moment the label is applied until the issue closes. That label is `P0`.